**Why `memory_stores/notes.yaml` is treated as a resource**

Nothing in the name `notes.yaml` suggests a Claude Managed Agents resource, yet the file is applied when it lies directly inside `memory_stores/`. The same location rule covers `agents/`, `environments/`, `vaults/` and `deployments/`. A file placed somewhere else can still qualify through a top-level `type:` key, and a folder qualifies by containing `SKILL.md`. These checks, along with a rule about filenames, are how the Anthropic CLI's `ant apply` (2.18.0 or later) decides what to sync when handed a directory or `.`.